`{"type": "disabled"}` is the explicit value for turning async tools off when creating a Claude Managed Agents session (beta, header `managed-agents-2026-04-01`):

```json
"async_tools": {"type": "disabled"}
```

Leaving the field out has the same effect, and in both cases the response reports `{"type": "disabled"}`. A null value is not a third option: the API answers `"async_tools": null` with status 400.